Near the end of her shift, a technical support specialist is partway through diagnosing a problem with AI help, and a colleague in another time zone must continue it. She wants him to get the reasoning along with the result. Firecrawl handles handoffs with Claude Tag, Anthropic's agent for team channels, which posts its work into the Slack thread. "A teammate can start an investigation in Slack and leave the working context visible for someone else to steer," said Eric Ciarla, Firecrawl's cofounder and Chief Growth Officer. "The AI session can become part of a team handoff." Anthropic's case study also reports that Firecrawl's support engineers now take their own tool requests to a merged fix in a single thread.